**First agent on the Claude API here. Claude thought, then asked for a tool. What exactly goes into `messages` before my tool result?**

Put in the whole `content` of the response, as a single assistant message, with nothing altered. In Python, where `content` is the array that the response returned:

```python
messages.append({"role": "assistant", "content": content})
```

Your tool results follow that message. For tool results this step is required: every thinking block from the turn in progress has to be sent, including any `redacted_thinking` blocks. Copying only the `tool_use` block isn't enough, and editing, reordering or dropping part of a run of thinking blocks returns a 400 error.